Compaction is the Claude API's server-side summarize-and-continue edit: the conversation is summarized and work carries on from that summary. As a cost lever it pays only in sessions long enough to need it. In the runs Anthropic measured for its platform documentation, compaction took roughly a third off the bill on the long run and saved nothing on the short run. Those figures are directional, so check the effect on your own workload.